**Q: What can I do with eligibility lists from the Anthropic Go SDK, and do I need a user profile ID for them?**

The beta resource `client.Beta.UserProfiles.EligibilityLists` has three methods, all GET requests, and none takes a user profile ID as a positional argument. `List` calls /v1/user_profiles/eligibility_lists and returns `*pagination.PageCursor[anthropic.BetaEligibilityList]`. `Get` takes an `eligibilityListID`, calls /v1/user_profiles/eligibility_lists/{eligibility_list_id}, and returns `*anthropic.BetaEligibilityList`. `Download` also takes an `eligibilityListID`, calls /v1/user_profiles/eligibility_lists/{eligibility_list_id}/content, and returns a raw `*http.Response` whose body you read yourself.

```go
resp, err := client.Beta.UserProfiles.EligibilityLists.Download(
	ctx,
	eligibilityListID,
	anthropic.BetaUserProfileEligibilityListDownloadParams{},
)
if err != nil {
	return err
}
defer resp.Body.Close()
```